**How do I switch off a plugin I installed in Claude Desktop?**

I went a little overboard trying out Claude Code plugins in the Code tab. There's one I want to remove completely and another I'd like to pause for a while. Where do I do that?

**Answer:** Both actions live in the same place. Click **+** next to the prompt box, and when that menu shows **Plugins**, select **Plugins > Manage plugins**. You can enable, disable, or uninstall plugins from there, so disable the one you want to pause and uninstall the other.

A local session gives you a second route: click **Customize** or **Plugins** in the sidebar, whichever label your app displays.